If the API no longer accepts a beta value that an organization webhook resource sends in the `anthropic-beta` header, the fix in the Anthropic Terraform provider has two steps. First the list of values is corrected, and then this command is run:

```shell
terraform apply -refresh=false
```

The list concerned is the `betas` argument of `anthropic_beta_organization_webhook`, and a change limited to it is an in-place update.